To stop certain members of a Claude Enterprise organization from sharing projects with other users, groups, or the organization, the custom role capability to restrict is Share projects. Existing shares stay as they are after it is switched off. Granting it doesn't make every project shareable, since projects in the new beta version can't be shared.